**Q: I'm designing a system where some Claude steps run side by side, others feed into each other, and requests branch depending on input. Are there established patterns for this in Claude Academy's Google Cloud course?**

All three have named patterns in "Agents and workflows", a section of the Claude Academy course "Claude on Google Cloud" that covers architecture patterns for autonomous AI systems. Running steps side by side is parallel execution, also called parallelization. Steps feeding into each other is operation chaining. Branching on the input is conditional routing. The section also teaches effective debugging strategies. Designing agent-based workflows with parallelization, chaining and routing patterns for complex AI systems is one of the course's learning objectives.